`CLAUDE.md` in anthropics/claude-code-playground, Anthropic's GitHub playground of Claude Code setups, skills and demos, has one instruction about the content of commit messages. It reads: "Do not add attribution trailers or model identifiers to commit messages." When Claude commits work in that repository, it is therefore told to leave out both the trailer lines that give attribution and any identifier of a model.